**Browser not verified, or standard Claude Desktop after a restart**

A sign-in message that the browser couldn't be verified calls for a network change: allow `captcha.claudeusercontent.com`, `hcaptcha.com`, and `*.hcaptcha.com`.

Seeing standard Claude Desktop after clicking **Restart**, instead of the organization's Claude Desktop 3P setup, points to the administrator's side. Make sure the **Connection** page in the Enterprise Admin Console was saved. The user should then quit and reopen Claude Desktop and accept the restart prompt when it appears.